# Troubleshooting an Orchestrator-Workers Pipeline

These entries apply to the Python implementation in the Claude Cookbook recipe "Orchestrator workers" (December 19, 2024). In it, an orchestrator LLM plans subtasks for each input and worker LLMs carry them out.

## The subtasks are poorly chosen

**Cause:** The orchestrator might not break the task down optimally. This is a known failure mode of the pattern.

**Response:** Treat prompt engineering as critical, and look first at the prompt that tells the orchestrator how to plan.

## A worker returns nothing, or something unusable

**Cause:** Workers may send back empty or malformed responses.

**Response:** The recipe's implementation includes validation that catches worker failures and handles them, which is where its error resilience comes from. If you built your own version, confirm that it checks each worker's response too.

## Parsing a response fails

**Cause:** The implementation coordinates through XML-based communication, chosen so that responses can be parsed reliably. That reliability depends on the models following the format exactly, and XML parsing can fail when they do not.

**Response:** Compare the raw response with the format you asked for. The recipe suggests considering JSON as an alternative format.

## Runs take too long

**Cause:** Processing in this implementation is sequential. Workers run one at a time, so each waits for the previous one to finish.

**Response:** Consider parallelizing the worker calls, with either `asyncio` or thread pools, for better performance.